Before changing how invoices are calculated, a contractor has to understand billing logic spread over dozens of files. Separately, he has unrelated errors to fix in three packages.

Anthropic's guide to Claude Code recommends subagents, isolated Claude instances with their own context windows, for both jobs. For research-heavy tasks, the signal is that gathering context requires reading dozens of files. A subagent explores the codebase and returns a summary, so the main conversation stays clean and receives synthesized findings instead of raw content. For the errors, the signal is that the sub-tasks have no dependencies between them. The guide recommends parallel subagents there, since three working simultaneously generally finish in less time. The contractor can ask in plain language, using a pattern like "Spin up subagents to fix these TypeScript errors across the different packages".